**Can I split Claude Code's cache writes by lifetime? And why do both split fields sometimes read 0 while `cache_creation_tokens` is positive?**

On Claude Code v2.1.300 or later, the `claude_code.api_request` OpenTelemetry event has two attributes for this. `cache_creation_5m_tokens` is the number of tokens the API response reports as written to the prompt cache with a five-minute lifetime, and `cache_creation_1h_tokens` is the number written with a one-hour lifetime.

Both values come from what the API response reports. When the response doesn't report them, each is `0`, even if `cache_creation_tokens` is above zero. Two zeros therefore don't prove that nothing was cached, and the pair won't always add up to `cache_creation_tokens`.